The forecast template of `exam-forecast`, a skill in the law-student plugin of Anthropic's claude-for-legal repository, closes with a heading marked `[UNCERTAIN — framing]`. The text under it notes that the forecast rests on a given number of past exams, that "Professors vary. Professors rotate.", and that topics stressed in earlier years can be de-emphasized when the syllabus shifts. It tells the student to treat the forecast as a weighting heuristic for study time, not a prediction, and ends: "The exam will include surprises."